**The "Use a different name on invoices" checkbox in Claude**

"Use a different name on invoices" is a checkbox shown when adding or updating a payment method in Claude's Settings > Billing. It serves businesses that sign up for an individual paid Claude account and want invoices to carry a name other than the one tied to the payment method. After checking the box, enter the company name in the "Bill to" field so that it is reflected correctly on the invoice. Invoices that are already completed cannot be changed retroactively.